**Where a usage row records its dimensions**

Identity values in a Claude token usage row are `actor`, `actor_type`, `api_key_id`, `user_profile_id`, `claude_tag_user_id` and `rbac_group_id`. The serving details are `model`, `product`, `service_tier`, `speed`, `context_window` and `inference_geo`. The remaining dimensions are `organization_id`, `workspace_id`, `claude_project_id`, `slack_channel_id`, `claude_tag_category`, `agent_id`, `session_id`, `deployment_id`, `environment_id` and `tags`. In the Claude API's beta Get Token Usage By Dimension endpoint (`GET /v1/organizations/analytics/usage`), all of these live together in each row's `group` object.